A help desk bot for a software company sends the same long product manual with every ticket. Each morning, its developer runs a free size check on the manual, hoping this will store it ahead of time and make the first real reply cheaper. Nothing gets stored.

Prompt caching is the Claude API feature that reduces cost and latency on repeated prompts by caching prompt prefixes, and it involves `cache_control` blocks. Token counting doesn't use it. The `/v1/messages/count_tokens` endpoint provides an estimate without caching logic.

A counting request may include `cache_control` blocks, so the developer doesn't have to strip them out before measuring. They trigger no caching there, though, because prompt caching only occurs during actual message creation. The morning call still yields an `input_tokens` estimate, while caching of the manual happens only through real Messages API requests.